**What is the `setup` service in the MCP Tunnels compose file, and how am I supposed to run it?**

It handles one-time provisioning for MCP Tunnels (private beta). The reference `docker-compose.yaml` puts it in the `setup` profile and builds it on the `mcp-gateway` image with a `/setup` entrypoint. This excerpt omits the hardening options:

```yaml
setup:
  image: us-docker.pkg.dev/anthropic-public-registry/images/mcp-gateway@sha256:62ddf0897778c80997ca789189a8a0bd63df241659d661ff9d5b0e06b5ee1dcd
  entrypoint: ["/setup"]
  command:
    - init
    - --api-url=https://api.anthropic.com
    - --output=dir:/data
    - --token-version=1
  environment:
    - API_TOKEN
  volumes:
    - ./tunnel-data:/data
  profiles: ["setup"]
```

Export your Tunnels API token as `API_TOKEN`, then run `docker compose run --rm setup`. Output goes to `/data`, which maps to `./tunnel-data` on the host. Revoke the API token before you continue with the deployment.